**How to gate and serve custom tool calls in Claude Managed Agents**

Custom tools in Claude Managed Agents (beta) resemble user-defined client tools in the Messages API. Claude decides when and how to call one, but it only emits a structured request. Running the operation and returning the result to the session is the job of your code. Three decisions follow from that arrangement.

**1. Decide whether the server should check each call.** Set the custom tool's `permission_policy` to `{"type": "auto"}`:

```json
{
  "type": "custom",
  "name": "get_weather",
  "description": "Get current weather for a location",
  "input_schema": {
    "type": "object",
    "properties": {
      "location": { "type": "string", "description": "City name" }
    },
    "required": ["location"]
  },
  "permission_policy": { "type": "auto" }
}
```

The field is `permissionPolicy` in the Java and PHP SDKs and `PermissionPolicy` in C# and Go. With this policy the server evaluates every call to the tool. Because your code still does the executing, it must run only the calls that were allowed.

**2. Decide where the tool is served.** If the session runs in a self-hosted sandbox, the environment worker can serve custom tools from that sandbox. Those tools may be wrappers around an MCP server that lives inside your network.

**3. Decide what to return.** Keep results to high-signal information. Include just the fields Claude needs for its next move, and prefer meaningful, stable identifiers like slugs or UUIDs to opaque internal references. Bloated results consume context and obscure what matters.